**Q: Shortest way to construct a user message for Claude in Java SDK v3? My old four-line builder chain no longer compiles.**

Call the factory method for the role:

```java
// v2
MessageParam message = MessageParam.builder()
    .role(MessageParam.Role.USER)
    .content("Hello, Claude")
    .build();

// v3
MessageParam message = MessageParam.ofUser("Hello, Claude");
```

The three factories are `ofUser`, `ofAssistant`, and `ofSystem`. In v3, which uses API version `2026-10-21`, `MessageParam` is a union of `UserMessageParam`, `AssistantMessageParam`, and `SystemMessageParam` instead of a single class with a `role` and a `content`. Both `MessageParam.builder()` and `toBuilder()` are gone. The nested `MessageParam.Content` type also moved out and is now the top-level `MessageContentParam`.

`BetaMessageParam` changes the same way, and its classes use the same names with a `Beta` prefix.